When Claude asks for a tool, the application runs the matching function. In the Anthropic Python SDK, a `stop_reason` of `"tool_use"` signals the request, and a content block of type `"tool_use"` carries the tool's `.name` and an `.input` dictionary of arguments. One handler inspects `response.content[-1]` and covers unrecognized names with a fallback:

```python
if response.stop_reason == "tool_use":
    block = response.content[-1]
    if block.type == "tool_use":
        if block.name == "send_text_to_user":
            send_text_to_user(block.input["text"])
        elif block.name == "get_customer_info":
            print(get_customer_info(block.input["username"]))
        else:
            print("Oh dear, that tool doesn't exist!")
```

Thinking blocks can precede the tool call on Claude Haiku 5.5, so identify blocks by type, not position. This logic comes from the SMS chatbot in the Claude Cookbook notebook "Tool choice", published May 15, 2024.